**Q: Two reps per task was enough to make the call in the single-agent-loop-kit as-tool example, right? That's what the baseline and v1 used.**

No. The baseline and v1 variants did use two reps of every task, but the README of the as-tool run in anthropics/single-agent-loop-kit lists this among the run's limits: "Two reps was too thin to decide on." Deciding whether to keep the `diagnostics` subagent as a tool took 16 more conversations, which were four more reps of tasks t01 and t10 on both variants. That brought those two tasks to six reps per side, and the README adds that "six reps is still a small number."